A new operations manager at a publishing group is mapping what the company has with Anthropic: a Claude Enterprise organization for editors, a Team plan for an imprint, and a Claude Platform organization that developers bought directly from Anthropic. He can't tell which of the three "is" the company.

In Claude centralized management, a beta on Enterprise plans, none of them is. The company and its commercial relationship with Anthropic are represented by the parent organization. Company-wide settings live at that level, including identity providers, domain verification and, where applicable, the Business Associate Agreement (BAA). Each individual Claude organization under the parent is a child organization, with its own users, admins and settings. All three on his list are types that count as child organizations, so his map shows one parent on top, managed at admin.claude.com, with the children beneath it.